A Team or Enterprise member who wants to ask Claude for quick answers and longer Cowork-style work without picking a mode can do so where Chat and Cowork unified is turned on. A Pro, Max, or Ultra subscriber gets that single entry point across web, desktop, and mobile once the staged rollout reaches the account. In both cases the feature is the new Claude experience, which combines Claude Cowork and chat.